A sticky note on a monitor at a greenhouse supplier reads "5 or 20?" The developer behind the crop-calendar agent remembers both numbers of minutes but not what each one governs, and long planting plans keep failing.

Both are defaults in self-hosted Claude Managed Agents, and each belongs to a different way of receiving replies through a model gateway, the service between the server and the model.

Twenty minutes is `limits.model_call_timeout`. It matters when replies don't stream: the read timeouts of the gateway and its proxies should be raised to match it.

Five minutes is `limits.stream_idle_timeout`. It matters when replies stream. If the gateway buffers a reply for longer than this, the server retries until the turn fails, and each attempt might be billed.

The developer first checks whether replies stream, then works with the matching limit.